**Attached floor plans never reach the sandbox**

An architecture software team gave its self-hosted Claude Managed Agents server a storage bucket, and uploads succeed. Yet the agent, running in Kubernetes sandboxes, finds no floor plans on disk, so a developer has been pasting their contents into prompts.

With Docker Compose, turning on the Files API (in preview on self-hosted servers) also starts copying between server and sandbox. Kubernetes needs a separate switch. With the sandbox images rebuilt from the release's archive and the `cma-filesync` image pushed, edit the sandbox values file of each environment and change two settings:

* `sandbox.files.enabled`: set it to `true`.
* `sandbox.workspace.size`: make it large enough for a session's attached files, its outputs, and its working directory together.

For this team, the size has to cover the plans, the exported schedules, and any intermediate files. A sandbox chart upgrade then applies the values.